Transfers of up to €100,000 were delegated to AI agents by customers who, by design, always kept the final approval. One customer had more than 500 monthly invoices produced as a single batch. Because users did not have to learn the platform beforehand, the onboarding barrier "is disappearing entirely," in the words of AI Lab Staff Product Marketing Manager Allison Pianpanya. Anthropic's case study gives these outcomes as reported by Qonto for its Claude-powered agents.